A programmer who has spent years on cross-platform code is starting a Windows meeting bot with Claude's help. Out of habit he assumes that the project will use the build generator he uses everywhere else, and he checks what the plugin's guidance says.

The zoom-meeting-sdk-windows skill, in the Zoom plugin of Anthropic's knowledge-work-plugins repository, tells Claude the opposite for new Zoom Meeting SDK for Windows projects. Its heading reads "Do NOT use CMake — Use native Visual Studio `.vcxproj`". The instruction is always to create a native Visual Studio `.sln` (solution file) plus `.vcxproj` (C++ project file).

The skill files this rule among what it calls "hard-won preferences from real project experience" and says to follow them when creating new projects. One reason it gives is that no extra CMake tooling or configuration step is required. To build and run, he opens the solution, selects x64 or x86, and presses F5.